**We operate under zero data retention, and I'm planning to roll out Claude Tag channels and Bundles as Terraform code. Anything that would block that?**

Yes. Zero data retention is an example of a restricted compliance configuration, and under one the Claude Tag API refuses requests to set up a channel, attach a Bundle, or change a setting. An apply can't do any of those three things.

Removing a channel is still allowed. The API removes it even while Claude is on, so don't change `enabled` beforehand, and remember that removal erases the channel's sessions and memory for good. The Claude Tag API is in beta and available to Claude Enterprise organizations only.